**Workflows are disabled on our self-hosted Claude Managed Agents server, yet `sched ... runs` still lists some. Did the setting fail?**

Not necessarily. Turning off dynamic workflows (beta; agent-written scripts that start many agents in the background) leaves runs that were already open untouched. They keep going until they finish or you end them. To stop them now, take the IDs from the `runs` output of `cma-server sched -config /etc/cma-server/config.yaml`, then replace `runs` with `end-run <session-id> <run-id>` for one run or `end-run <session-id> --all` for a session's runs. An ended run can't be resumed. To verify the setting itself, try to create a `multiagent_20261001` agent with workflows enabled and look for a `400` containing `this server runs no workflows`.